A property manager worries that a stray thumb will wipe a row from the to-do panel on his home screen, which is tied to an app he connected to Claude. The panel is a custom widget from Claude for Android, in beta on Pro, Max, and Ultra, and it has steps for such actions.

Normally a widget changes things in a connected app only after the user taps it. For a delete or a similar action, it usually shows "Tap again," and the second tap carries the action out. In some cases the Claude app shows the details and asks first, for example before sending an email or a message, or when the widget also uses Claude. These describe normal and usual behavior, so he should read what appears before tapping.